**Test plan: cases for a Go function that interprets Claude code execution responses**

The function under test walks `response.Content` from `client.Messages.New` in the Anthropic Go SDK, prints an outcome, collects generated file ids and prepares `next`, a follow-up request that loads Agent Skills through `Container.OfContainers`.

1. **Bash result.** Input: a `BashCodeExecutionToolResultBlock` whose `b.Content.Type` is `"bash_code_execution_result"`. Expect `Stdout` and `ReturnCode` to be printed, and each `FileID` in `b.Content.Content`, the list of generated files, to be collected in that branch.
2. **Bash error.** Input: the same block with any other type. Expect `b.Content.ErrorCode`. These two cases cover the block, which needs only a two-way check.
3. **Plain result.** Input: a `CodeExecutionToolResultBlock`, which can appear when another tool lists code execution in `AllowedCallers`, with type `"code_execution_result"`. Expect stdout and the exit code.
4. **Encrypted result with a file.** Input: type `"encrypted_code_execution_result"`. Stdout is unreadable, so expect `ReturnCode` and `Stderr`. The file id must still be collected.
5. **Remaining types.** Expect the `default` branch to print `ErrorCode`.
6. **No container.** Input: `response.Container.ID` is `""`. Expect `next.Container.OfContainers.ID` to stay unset.
7. **Container present.** Expect that field to equal `anthropic.String(response.Container.ID)`.

This code passes cases 3 to 5. Case 4 passes because the file loop follows the switch:

```go
case anthropic.CodeExecutionToolResultBlock:
    switch b.Content.Type {
    case "code_execution_result":
        fmt.Println("stdout:", b.Content.Stdout, "exit:", b.Content.ReturnCode)
    case "encrypted_code_execution_result":
        fmt.Println("encrypted output, exit:", b.Content.ReturnCode, "stderr:", b.Content.Stderr)
    default:
        fmt.Println("error:", b.Content.ErrorCode)
    }
    for _, output := range b.Content.Content {
        fileIDs = append(fileIDs, output.FileID)
    }
```